**I'm following steps for republishing a live artifact in Claude Cowork, but my screen doesn't quite match. Also, the "Chat" and "Cowork" choices vanished from where I type. Is something broken?**

Those missing choices are the sign that you have the new Claude experience, which combines chat and Cowork. When the message box no longer shows "Chat" and "Cowork" options, you're on it, and some steps for working with live artifacts (artifacts made in Cowork before August 19, 2026) may look different from instructions you're following. The new experience is rolling out to Pro, Max, and Ultra plans. Team and Enterprise plans have it where **Chat and Cowork unified** is turned on.